# Consult rate: why 88% and 1 in 300 both disappointed

In an advisor architecture, one model, the executor, does the task and can ask a second model, the advisor, for guidance. The consult rate is the share of tasks on which it asks. Anthropic measured two pairings on Chartography, Surge AI's 100-question chart-reading benchmark, using the Claude Managed Agents advisor. They landed at opposite extremes.

**Frequent consults.** On August 30, 2026, Claude Opus 5 at `low` effort asked a Claude Fable 5.1 advisor for help on 88% of tasks in both of its runs. The runs scored 63.0 and 67.0, a mean of 65.0, and each chart cost $0.47 USD. Claude Fable 5.1 working alone at `medium` scored 67.5, which is equal within run-to-run noise, and the pairing cost about 1.8 times as much per task. Once a consult fires on most tasks, running the stronger model itself is the cheaper arrangement.

**Almost no consults.** On September 20, 2026, Claude Opus 5.5 at `low` had a Claude Fable 5.1 advisor configured and used it on 1 of 300 tasks. Its three advisor runs scored 59, 63 and 63, all below its solo runs of 70, 68 and 68. Server-side fallback was off, and a safety classifier judged every tool call.

**Limits on these numbers.** Repeated runs of one configuration spread by as much as 10 points. The scores compare only with one another: Claude Sonnet 4.6 graded in place of the reference judge and tools were available, which rules out the published leaderboard. The Chartography results in the Claude Opus 5.5 system card are also off limits, since they come from a different grader at `max` effort.